The container image for a bakery's allergen-label proofreader was stripped down to almost nothing, and it runs as an ECS task. Before planning how it will sign in to Claude with its AWS identity, the developer checks whether the task is ready at all.

Workload Identity Federation lets an AWS workload exchange an AWS-signed OIDC token for Claude API access, and it has two prerequisites on the workload itself:

- **An attached IAM role.** This applies to an EKS pod, ECS task, Lambda function, or EC2 instance. On the recommended path, the token from STS `GetWebIdentityToken` asserts the caller's IAM identity.
- **The `aws` CLI or an AWS SDK** available in the workload.

The task already has a role, but the image contains no AWS tooling. The developer adds `boto3` for Python, choosing a version that includes the `GetWebIdentityToken` API.